**Saving a few tokens, losing the cached prefix**

Most chats in a bike-share support bot are quick, so its developer keeps the tool list short. Only when a rider disputes a trip does the bot start a slow GPS reconstruction, and only then does the code append the wait tool, which Claude calls to wait on a running async tool call. Each disputed trip shows a prompt cache miss on the Claude Messages API.

The cause is the timing. Adding the wait tool changes `tools`, and a change to `tools` invalidates the prompt cache.

The fix is to declare the wait tool on the first request of every conversation that might use async tools, so that `tools` stays the same when the slow job begins. This also protects preserved thinking, since adding or editing the wait tool entry can fail its prefix check.